# Decision guide: which MCP tunnel certificate steps apply to you

Certificate maintenance for a Claude Enterprise MCP tunnel with your own certificates depends on your role and on how the tunnel was installed.

**Who can change the trusted certificate authority (CA)?** An Owner or Primary Owner does it in claude.ai. From **Organization settings > Tunnels** (https://claude.ai/admin-settings/tunnels), they open the tunnel's page and choose **Add certificate**. If you hold the CA, give them `ca.crt` and keep the CA key secret.

**What if the uploaded CA's fingerprint is wrong?** Compare the new row's full fingerprint with the one you printed locally. Where they differ, the Owner revokes just that row and adds the file once more. Revoking a CA that is in use would make requests fail.

**How do you write a renewed server certificate?** Pick by install type.

*Helm* updates the `tunnel-tls` Secret named by `serverCertSecret`, from the directory containing the new files:

```bash
kubectl -n mcp-tunnel create secret generic tunnel-tls \
  --from-file=tls.crt --from-file=tls.key --dry-run=client -o yaml |
  kubectl -n mcp-tunnel patch secret tunnel-tls --patch-file /dev/stdin
```

*Argo CD or `kubectl apply`*, including Kustomize, uses the Helm instructions wherever the tool lacks its own.

*Docker Compose* copies the files from the deployment directory, where `/path/to` stands for their location:

```bash
sudo cp /path/to/tls.key data/tls.key && sudo cp /path/to/tls.crt data/tls.crt
```

Avoid `mv` and `install` here, since the proxy misses files replaced that way. Creating both containers again is the remedy if you used one of them and the log shows neither a reload nor a failure.

**Which name goes in the commands?** Helm commands assume `values.yaml` and the name `mcp-tunnel`. An install that has another install name uses it in place of `mcp-tunnel` in every step and command.